A home-automation hobby app has an agent on Claude Fable 5 that spends a long asynchronous run wiring up a customer's devices. Early on it produces a configuration snippet the customer should paste into a hub right away. The developer's workaround ends the agent's turn to show the snippet and then restarts the job, which breaks the run into pieces.

A send-to-user tool removes that workaround. It is a client-side tool, defined by the developer, whose input is the message to display. Claude calls it with the snippet, the app shows that input and returns a simple acknowledgement, and the turn carries on. Tool inputs are never summarized, so each character Claude passes reaches the customer intact.

Defining the tool is only half the job. Claude Fable 5 rarely calls it unless the system prompt tells it when to.